**Q: Our analytics evals start failing whenever the underlying numbers update, even though the agent did nothing wrong. Any fix?**

Anthropic's data team names this exact problem in its June 3, 2026 article on self-service analytics with Claude: an eval written against live data goes stale the moment the underlying number moves. Its recommendation is to anchor ground truth so it can't drift, and it gives three ways to do that. You can pin every eval to a snapshot date, write the eval against a stable fact table, or have the grader judge the agent's query rather than its number. The team further recommends wiring the suite into CI, so that a PR touching a dependency re-runs the affected evals.